A spreadsheet with three hand-typed columns (agent ID, sandbox ID, current revision) is how a ski-jacket brand's support team tracks its Claude Managed Agents setup. It goes stale after nearly every rollout.

The Anthropic Terraform provider (beta) already exposes all three values. Every change applied to an `anthropic_beta_agent` resource publishes a new server-side version of the agent, and the resource exports `version` for pinning. The `id` attributes of the agent and of its `anthropic_beta_environment` are the IDs that a session needs. For resources labeled `assistant` and `sandbox`, `output` blocks surface them:

```hcl
output "agent_id" {
  value = anthropic_beta_agent.assistant.id
}

output "environment_id" {
  value = anthropic_beta_environment.sandbox.id
}

output "agent_version" {
  value = anthropic_beta_agent.assistant.version
}
```

The support backend can take its IDs from these outputs, and the team can pin to a specific version instead of copying a number by hand.